Chat and Cowork unified, the new unified Claude experience on Enterprise plans, turns on by default on November 16, 2026 only if no admin has turned it on or off for the organization; a choice already made stays in place. Owners and Primary Owners can turn it off at any time in Organization settings > Capabilities. If Chat or Cloud code execution and file creation is off, nothing turns on, but after November 16, 2026 the new experience turns on as soon as both are on.